The BiggerPockets plugin for Claude offers multi-year projections in addition to the headline numbers, such as monthly cash flow and cap rate, that its deal calculators return. The projections are optional. As described in the plugin's Claude marketplace listing, they show how a real estate deal pencils out, meaning how its numbers work, over a 30-year hold. The deal calculators themselves require BiggerPockets Pro or an active free Pro trial.